**Decision guide: where live artifacts continue in Claude Cowork**

Claude Cowork has changed the kind of artifact it makes. Anthropic announced on the claude.com changelog that Cowork now makes standard artifacts, meaning artifacts that work like any other artifact in Claude, and that these are generally available. The earlier kind, called live artifacts, continues in two situations. Two questions identify them.

**Question 1: How is the organization configured?**

Anthropic names three configurations whose organizations keep using live artifacts:

- customer-managed encryption keys
- zero data retention
- a HIPAA-ready configuration

The list is joined by "or," so any one of the three is enough. An organization that has one of them stays with live artifacts in Cowork and does not move to the standard kind. For an organization with none of them, the general announcement applies, and Cowork makes standard artifacts.

**Question 2: When was an existing live artifact made?**

This question covers work that already exists. If the live artifact was made in Cowork before August 19, it remains in the Artifacts view and continues to function.

**Keeping the two questions apart**

The first question turns on an organization's setup and decides which kind of artifact that organization keeps using. The second turns on a date, August 19, and decides what happens to live artifacts created earlier.